An `AnthropicClient` created without a credential in the Anthropic C# SDK v13 (Claude API version `2026-10-21`) looks for one when it is first used. It takes the first match among `ANTHROPIC_API_KEY`, `ANTHROPIC_AUTH_TOKEN`, `ANTHROPIC_PROFILE`, the workload identity federation variables and the active profile on disk. If the first two are both set, a warning goes to stderr once. Because the search waits until first use, an `ANTHROPIC_PROFILE` that doesn't exist throws from the first request instead of the constructor.